`hashicorp/anthropic` is the address Terraform searches for when a module uses Anthropic resources or data sources without declaring where the provider comes from, and `terraform init` fails as a result. The fix goes in the module's own `required_providers` block:

```hcl
source = "anthropics/anthropic"
```

Every module that uses the Anthropic Terraform provider's resources or data sources needs that line.